**I was told Managed Agents cloud sandboxes are basically just for Python and JavaScript. Our monorepo has Go, Rust, Java and some C++. Are we out of luck?**

You were told wrong. Beyond Python, Node.js, and Ruby, the cloud sandboxes of Claude Managed Agents (beta) ship these toolchains:

| Language | Version | Package or build tools |
| --- | --- | --- |
| Go | 1.27 | Go modules |
| Rust | Stable toolchain via rustup | Cargo |
| Java | OpenJDK 21 | Maven, Gradle |
| PHP | 8.3 | Composer |
| C/C++ | GCC 13 and Clang | make, CMake, Ninja |

All four of your languages are covered without an installation step. This holds for `cloud` environments, which run on Anthropic-managed infrastructure. A self-hosted sandbox has whichever compilers your own worker provides.